**Testing whether a model supports PDFs, images, citations or batches**

Code that must know whether a model accepts PDF or image content blocks, generates citations, works with the Batch API, or supports structured output, JSON mode and strict tool schemas can check the beta `GET /v1/models` response from the Claude API. The relevant keys are `pdf_input`, `image_input`, `citations`, `batch` and `structured_outputs`, each answering through a `supported` boolean. Every known capability has its key present. They live under the model's `capabilities` object, which may be `null` and should be checked first.